Agnieszka Perez administers her company's Claude Enterprise organization. A reporting engineer asks her for a credential so a nightly job can read the details of the project label categories defined in claude.ai, and she needs to know what kind of key to hand over.

For the Claude API's Get Project Tag Key endpoint (`GET /v1/organizations/apps/project_tag_keys/{project_tag_key_id}`), the accepted credential is an Admin API key at the organization level that has the `read:project_tags` scope. Both parts matter: the key belongs to the organization, and it carries that scope. The job sends it as a Bearer token in the `Authorization` header.

The engineer also has to include `anthropic-beta: ce-project-tags-2026-10-09`, since the Admin API for project tags is in beta and open to eligible Claude Enterprise organizations.